Before ruling on a new integration for Claude, a department head at an engineering consultancy wants to know who asked for it. She plans to talk to those colleagues, beginning with whoever asked last.

List Connector Request Requesters answers that. It belongs to the Claude platform's beta Connector Requests API, where a Connector Request records members' asks for a directory connector. The endpoint takes the connector's identifier in its path:

```
GET /v1/organizations/connector_requests/{directory_connector_id}/requesters
```

It lists the members who asked for that one directory connector, with one entry per request, newest first. Two details matter when she reads the result. The first entry is the latest ask, which tells her where to start. Entries are also counted per request, so the list's length is a number of requests.